A group with more members than one response holds has to be read from the Claude API in several requests. After each call to `GET /v1/compliance/groups/{group_id}/members`, the response says whether further records remain and supplies a token for fetching them. The client sends that token back without parsing it, since its format may change without notice. In List Compliance Group Members, the flag is `has_more`, the token is `next_page`, and the query parameter that receives it is `page`.